**Is there a working example of sender access control for Claude Code channels that I can read? I'm curious how the allowlist gets its first entries.**

Look at the Telegram and Discord channels. A channel is an MCP server that pushes events such as chat messages into a Claude Code session, and both of these gate direct messages on a sender allowlist. They bootstrap that list by pairing, and either implementation shows the full pairing flow.

Both are in the `anthropics/claude-plugins-official` GitHub repository, under `external_plugins/telegram` and `external_plugins/discord`:

- https://github.com/anthropics/claude-plugins-official/tree/main/external_plugins/telegram
- https://github.com/anthropics/claude-plugins-official/tree/main/external_plugins/discord

Telegram and Discord are included in the channels research preview. If you're in a Team or Enterprise organization, channels must be explicitly enabled there.